Windmill HR, the connector that links Claude to the Windmill performance review platform, includes a set of feedback features. Through it, a user can give feedback and shoutouts, request feedback about anyone on their team, and query everything that has been shared. One example prompt offered for the connector is "Summarize the feedback Sarah received this quarter."